**Q: Our vendor's MCP server only has an SSE endpoint. A coworker added it to Claude Code with the HTTP flag and it connected anyway. How did that work?**

Your coworker benefited from an automatic fallback. A service that exposes only an SSE (Server-Sent Events) endpoint can be added with the same command as an HTTP server:

```bash
claude mcp add --transport http <name> <url>
```

Claude Code attempts the HTTP transport first, and when the server doesn't accept it, switches to SSE. This switch needs Claude Code v2.1.265 or later, so on an earlier version pass `--transport sse` instead. SSE itself is deprecated, so use an HTTP server if the vendor makes one available.